# Worked example: a first task in the Claude Desktop Code tab

Priya has just installed Claude Desktop and wants Claude Code to fix a broken signup form in her web app.

She launches Claude, signs in, and clicks the **Code** tab. Before writing anything, she works through the row under the prompt box. She chooses the environment, which is where Claude runs, and then her project folder. Toward the right end of the row she finds the model picker and selects a model. The mode selector in the same row sets the permission mode, meaning how much autonomy Claude has. The **Permission mode** option in the prompt box's **+** menu would have done the same job. She doesn't deliberate long, since both the model and the permission mode can be changed while the session is under way.

She types "Fix the validation on the signup form" and presses **Enter**. Claude begins reading project files, making changes, and running commands, based on her permission mode.

While a command is running, she realizes that only the email field should change. The command itself is fine, so she leaves the stop button alone, because that would interrupt immediately. She types the correction and presses **Enter**. The running action continues, Claude reads her message once it completes, and it adjusts before the next step.

Priya then previews the app in the Browser pane as Claude verifies its changes, with an external site open alongside it for reference. She reviews the diff, leaves a comment, and watches the resulting PR go through CI. For an iOS app, she could have watched Claude run and test it in the iOS Simulator pane.